**Which key and scopes do I need to read a Plugin version?**

Two kinds of credential work with the Claude API's Get Plugin Version endpoint (`GET /v1/organizations/plugins/{plugin_id}/versions/{version}`). The first is an Admin API key that carries the `read:plugins` scope or the `read:org_audit` scope; one of the two is enough. The second is a Compliance Access Key with the `read:compliance_org_data` scope. That second option has a condition: `read:compliance_org_data` is accepted only while the Compliance API is enabled. The endpoint belongs to the Plugins API, which serves Claude Enterprise organizations only and excludes those with HIPAA readiness enabled.